Sofia is designing a database table for the per-step token records of a multi-model assistant. Her first draft made the model name a required column, and some rows now fail to insert.

The records come from `usage.iterations` in a beta Messages API response (`POST /v1/messages`), where each entry is one iteration. All four entry types share five fields: `cache_creation` (which can be null), `cache_creation_input_tokens`, `cache_read_input_tokens`, `input_tokens` and `output_tokens`.

The `model` field is where they differ:

- `message` entries carry `model`, and it may be null.
- `advisor_message` entries, which cover advisor sub-inference usage, carry `model`.
- `fallback_message` entries, for the fallback-model attempt that served the response, carry `model`.
- `compaction` entries have no `model` field.

Sofia makes the model column nullable and keeps `type` as its own column, so a compaction row can be told apart from a `message` row with a null model.